**`skills().versions().download` in the Anthropic Rust SDK**

`client.beta().skills().versions().download(VersionDownloadParams)` downloads the content of one skill version in the Anthropic Rust SDK. It sends `GET /v1/skills/{skill_id}/versions/{version}/content`, and awaiting the call returns a `ByteStream`. The method belongs to the beta client. The non-beta `client.skills().versions()` has `create`, `retrieve`, `list` and `delete` but no `download`.

```rust
// params: VersionDownloadParams
client.beta().skills().versions().download(params).await
// returns ByteStream
```